**Cost build-up in `quote-build`**

The `quote-build` skill in Claude for Manufacturing assembles a job's cost from six components: material, labor, machine, setup, outside processing and tooling. It re-amortizes setup at every quantity break, meaning the setup cost is spread again over each order quantity that is priced. Margin then goes on its own line; the skill's instruction is "Margin on its own line. Never buried."